**Q: Our designer clicks the Claude sign-in button on our login page and it fails, though it works for me. The OAuth app says Test users only. Fix?**

Put the designer's email address on the app's **Test users** list. While **Who can link**, on the app's **Settings** tab in the Claude Console, reads **Test users only**, a tester who isn't on that list can't sign in.

The same restriction affects your public login page in this beta of signing in with Claude: anyone else who sees the button gets a failure. Show it only to your test users, for example by checking a cookie, and make sure the login page recognizes your designer's browser as a tester's.